A real-estate chatbot gets one conversation rejected whenever it asks the server to hold the history. The developer wants the buyer to get an answer anyway.

The chatbot uses message threads, a Claude Messages API beta, and the error body shows `error.details.error_code` as `thread_unsupported_request`. Either a create or a continue request can return it. The hand-written pattern then gives up on threading for that conversation: it sends the failed turn, and every later turn, without `thread`. In Python, with `error_code(e)` reading that field:

```python
try:
    reply = client.beta.messages.create(
        model="claude-opus-5-6", max_tokens=16000, cache_control={"type": "ephemeral"},
        system=SYSTEM,
        messages=history + new_messages,
        thread={"type": "create"},
        betas=["message-threads-2026-08-12"],
    )
except anthropic.APIStatusError as e:
    if error_code(e) != "thread_unsupported_request":
        raise
    threaded = False
```

The continue request's handler sets the same flag. While it is false, the bot sends its full history on each turn.